A first-time principal investigator wants reviewers to see that her placebo-controlled trial assigns people fairly, so she is tempted to spell out every mechanic of the assignment scheme in the protocol. Her co-investigator worries that site staff reading it could guess who gets what.

The co-investigator has the NIH-FDA Phase 2 and 3 protocol template on his side. Section 6.3, "Measures to Minimize Bias: Randomization and Blinding," in the copy included with the clinical-trial-protocol skill in Anthropic's anthropics/healthcare repository, calls for a description or a table showing how participants will be assigned to study groups, without being so specific that blinding or randomization might be compromised. She may state, for example, the ratio between intervention and placebo groups. On anything more revealing the template is blunt: "DO NOT include details that might compromise these strategies."